In the left pane of his terminal, a developer at a comic-book subscription service runs everyday `ant` CLI commands. In the right pane he is about to run `ant auth login --profile admin --admin` to get an `org:admin` token for the Admin API, assuming the left pane is unaffected.

It is affected. That sign-in makes `admin` the CLI's active profile, and other shells use the active profile too. Until he switches back, clients in the left pane that rely on it, such as the `ant` CLI, can run as an admin.

The safeguard is to record the starting state. Before signing in, he lists his profiles and notes the one marked with an asterisk:

```bash
ant profile list
```

When the admin work is finished, he reactivates that profile. If it was `default`, the command is:

```bash
ant profile activate default
```